**rnaseq and atacseq samplesheet formats in nextflow-development**

The `nextflow-development` skill in Anthropic's Bio-Research plugin gives a four-column CSV samplesheet for each of two nf-core pipelines. Both start with `sample`, `fastq_1` and `fastq_2`. The rnaseq format ends with `strandedness`, set to `auto` in the example, and the atacseq format ends with `replicate`. Each example writes FASTQ locations as absolute paths.

rnaseq:
```csv
sample,fastq_1,fastq_2,strandedness
SAMPLE1,/abs/path/R1.fq.gz,/abs/path/R2.fq.gz,auto
```

atacseq:
```csv
sample,fastq_1,fastq_2,replicate
CONTROL,/abs/path/ctrl_R1.fq.gz,/abs/path/ctrl_R2.fq.gz,1
```